# Bug hunt: a Python consistency fetch, before and after

The function below calls the consistency endpoint of the Access Transparency transparency log (beta, Anthropic Compliance API) with the Python `requests` library. The endpoint returns hashes proving that the latest checkpoint, a signed statement of the log's state, extends an earlier one.

```python
import os, requests

URL = "https://api.anthropic.com/v1/compliance/transparency_log/consistency"

def fetch_proof(held_size):
    r = requests.get(URL, params={"from": held_size - 1})
    body = r.json()
    return sorted(bytes.fromhex(h) for h in body["hashes"])
```

**Bug 1: no credentials.** The request needs the Compliance API key in `x-api-key`.

**Bug 2: `from` is shifted.** It must be the tree size of the checkpoint you hold. This required integer is valid from 1 through the latest checkpoint's tree size, and anything lower or higher returns `400`. A held size of 1 would become 0 here and fail.

**Bug 3: wrong encoding.** The entries of `hashes` are base64 strings.

**Bug 4: sorting.** The hashes arrive in RFC 9162 order, and that order must be preserved.

**Bug 5: `checkpoint` is dropped.** That string is the latest signed checkpoint. The proof extends to it, and it carries the tree size.

```python
import base64, os, requests

def fetch_proof(held_size):
    r = requests.get(
        URL,
        params={"from": held_size},
        headers={
            "x-api-key": os.environ["ANTHROPIC_COMPLIANCE_ACCESS_KEY"],
            "anthropic-version": "2026-10-21",
        },
    )
    r.raise_for_status()
    body = r.json()
    assert body["type"] == "transparency_log_consistency_proof"
    hashes = [base64.b64decode(h) for h in body["hashes"]]
    return hashes, body["checkpoint"]
```

The endpoint also accepts `organization_id`, an optional string that this version omits. The function only fetches the proof, so the caller still has to verify it.